The canvas-design skill (anthropics/skills, Anthropic's GitHub repository of skills for Claude) sets the form of the design philosophy, the aesthetic statement written before any artwork is made. Claude is told to make it 4-6 paragraphs long, to fill it with poetic design philosophy that brings the core vision together, to avoid repeating the same points, and to output it as a .md file. It stays generic, with no mention of the intention of the art, "as if it can be used wherever."